**Q: The security scan on one of our organization's Claude skills apparently never ran. Do I have to upload the whole thing again to trigger another scan?**

You don't. Open the item's page by selecting its row on the **Inventory** tab of **Plugins & skills**, or on the **Plugins** page, in **Organization settings** of your Team or Enterprise organization. Then open the menu on that page and select **Retry scan**.

Read the notice on the page first. When a plugin's or skill's security scan warns, fails, or couldn't run, that notice gives both the result and the reason. The scan itself is turned on by the **Skill and plugin security scanning** switch on the **Policy** tab.